**Text from strangers and a tool that runs commands**

When an agent summarizes messages submitted by members of the public, it is reading untrusted input. Suppose it also holds a tool that runs commands. Claude Managed Agents (beta) deployments should keep such input away from powerful tools, so review this agent's tools and its credentials together. The command tool, like any tool that writes files or changes records, should not have the permission value `always_allow` on this agent.